**Rerouting a gateway alias affects existing conversations**

Pointing an LLM gateway's model alias at another model has a side effect on Claude Desktop on 3P conversations already in progress: their thinking blocks, produced by the previous model, now go to the new model. One exception applies before Claude Desktop 19.28495.1, where a conversation reopened after the switch leaves the blocks out if gateway responses identify the model behind the alias. When the blocks are sent, on models with preserved thinking, the provider can answer `400` and report that a thinking block's signature is invalid.